Code running in a Claude Managed Agents sandbox may turn out to reach a site that the developer opened only for web searching and page fetching. That is expected under `limited` networking, the deny-by-default policy of an environment. The permission given for the `web_search` and `web_fetch` tools and the permission given to the sandbox container come from the same list, so a host added for the tools is open to the sandbox too. The list in question is `allowed_hosts`, found in the environment's `networking` block.